# Lab exercise: predict what an idle session does to the worker

This exercise uses Claude Managed Agents (beta) with a `self_hosted` environment. `EnvironmentWorker` is the SDK helper that polls for sessions and runs their tools. Its idle limit is how long it waits on an idle session before finishing with it.

**Setup.** Attach one memory store to a session and give the worker a 5-minute idle limit, up from the default of 60 seconds.

| SDK | Option | 5 minutes | No limit |
| --- | --- | --- | --- |
| Python | `max_idle` | `300` | `None` |
| TypeScript | `maxIdleMs` | `300_000` | `0` |
| Go | `MaxIdle` | `anthropic.Ptr(5 * time.Minute)` | `new(time.Duration)` |

**Step 1.** A worker claims the session. *Expected:* a local copy of the store appears under `/mnt/memory/<store>/`.

**Step 2.** The session sits idle for ten minutes with a `requires_action` stop reason. *Expected:* the worker keeps the session, because that kind of idle time is excluded from the limit.

**Step 3.** The session goes idle with a different stop reason, and five minutes pass. *Expected:* the worker finishes with the session and removes the `/mnt/memory/<store>/` directory. The memories remain in the store, and the session itself is still open.

**Step 4.** You send a user message. *Expected:* a worker claims the session again. It might be the original worker or another one, and it downloads the store afresh.

**Extension.** Name the other events that remove the local directory. *Answer:* the session ending, stopping the session's work item, and stopping the worker gracefully. None of these removals touches the contents of the store.